Before designing her own on/off switch, Wei wants to see how a working Claude Code plugin does it. The plugin-settings skill in plugin-dev cites the multi-agent-swarm plugin as a real-world example. Its hook, `agent-stop-notification.sh`, first checks whether `.claude/multi-agent-swarm.local.md` exists and exits quickly if it doesn't. Otherwise it parses the YAML frontmatter, the block between the `---` markers, for `coordinator_session`, `agent_name` and `enabled`. Those three fields look like this in the example file:

```markdown
---
agent_name: auth-implementation
coordinator_session: team-leader
enabled: true
---
```

The hook sends notifications to the coordinator if `enabled` is set to true. That makes `enabled: true/false` a quick way to activate or deactivate the plugin: with `enabled: false`, the coordinator isn't notified.